The `github_app_installation_unlinked` activity (object name `GitHubAppInstallationUnlinked`) appears in the Claude Compliance API feed, `GET /v1/compliance/activities`. It reports that an installation of the Claude GitHub App or the Claude Approvals GitHub App, meaning a GitHub organization or user account where the App is installed, was unlinked from the organization. From then on, the organization's Claude Code features can no longer act on that GitHub account's repositories through the installation.

```
GET /v1/compliance/activities?activity_types[]=github_app_installation_unlinked
```